# Four mistaken beliefs about Voyage AI embeddings

Voyage AI is an embeddings provider that Claude developers can use, since Anthropic supplies no embedding model. An embedding is a vector of numbers that represents a text's meaning.

**"`input_type` is optional polish."** For retrieval of any kind, RAG (retrieval-augmented generation) included, it should be neither omitted nor set to `None`. Mark the search text with `input_type="query"` and the searchable texts with `input_type="document"`. That distinction can create better dense representations and so better retrieval.

**"Cosine similarity is the only valid measure."** Three functions work: cosine similarity, dot product and Euclidean distance. The vectors are normalized to length 1, which makes dot product equivalent to cosine similarity and faster to calculate. Sorting by Euclidean distance produces the same ranking as sorting by cosine similarity.

**"Embeddings always arrive as floats."** `float` is only the default of the `output_dtype` parameter. On supported models, the other choices are `int8`, `uint8`, `binary` and `ubinary`. The default returns 32-bit (4-byte) single-precision numbers and remains the most precise and accurate option for retrieval.

**"A negative integer in `binary` output means a negative embedding value."** Each integer packs eight separate one-bit values, where a positive number becomes 1 and zero or anything below becomes 0. The values -0.03955078, 0.006214142, -0.07446289, -0.039001465, 0.0046463013, 0.00030612946, -0.08496094 and 0.03994751 include four positives and yield 01001101, most significant bit on the left. `ubinary` reports that byte as 77. `binary` reports -51, because its offset method computes 77 - 128.